**Q: Does my MCP client really need an error path for dynamic registration? I've been treating it as a step that always succeeds.**

It needs one. The Model Context Protocol (MCP) specification, revision `2026-07-28`, says that MCP clients MUST be prepared to handle registration failures due to redirect URI constraints when the authorization server implements OpenID Connect (OIDC). Such servers may restrict redirect URIs according to the `application_type` parameter, so a Dynamic Client Registration request can be turned down.

When a registration request is rejected, your client SHOULD surface a meaningful error to the user or developer. It MAY also retry with an adjusted `application_type` or with conforming redirect URIs. Keep in mind that Dynamic Client Registration is deprecated as of protocol version `2026-07-28` and is retained for backwards compatibility.